**Q: A Zoom Video SDK app in Flutter is purely client-side, right? I was planning to skip building a server.**

No, a backend is one of the core prerequisites. The Flutter setup guide in the Zoom plugin's Video SDK skill, part of a partner-built Claude plugin in Anthropic's knowledge-work-plugins GitHub repository, lists three:

1. A Flutter and Dart toolchain compatible with the wrapper version.
2. iOS/Android native setup aligned with what the package expects.
3. A backend service that generates Video SDK JWTs (JSON Web Tokens).

The third item is the server you were going to skip. The same guide's security baseline points the same way: it says never to embed the SDK secret in the app bundle and to issue short-lived session tokens server-side.